**Can I set `auto_raise` on a spend limit myself to give a group a temporary bump?**

No. In the Claude API, `auto_raise` on a `spend_limit` object is read-only, and only a Claude Enterprise member's per-user limit can have one. Limits at other scopes, including groups, show `null`, as does any limit without a raise. The field is set when that member's spend limit increase request is approved automatically, under the organization's auto-approval setting. It describes a temporary raise and includes an `expires_at` timestamp. Anthropic reverts the limit some time after `expires_at`, so do not count on the limit changing back at that exact moment.